Pharmacology students using a flashcard-deck generator see "Chapter 4 ready" seconds after they click start, and the deck is empty. The developer recently added a live view of each chapter's helper and reused the rule that an arriving message means a helper is done.

In Claude Managed Agents (beta), a coordinator agent delegates to subagents, each running in a child thread with its own event stream. One delegated task shows up twice under different names: `agent.thread_message_sent` on the primary (session-level) stream, and `agent.thread_message_received` on the child's stream. The arriving message that triggered "ready" was the assignment itself.

Any handler that treats `_received` as "a subagent finished" is wrong once it reads a child stream. On a child stream, treat that event as an incoming message, and end the read on `session.thread_status_idle` after checking its `stop_reason`.